`target_type` is the optional filter on `GET /v1/organizations/plugins/{plugin_id}/installation_settings` in the Claude Enterprise Plugins API, and it takes `organization` or `rbac_group`. The endpoint (scope `read:plugins`) shows who can use an organization-owned plugin: each group's setting plus any organization-wide setting the plugin holds, ordered by `created_at` descending. Iterating in the Python SDK fetches more pages as needed:

```python
client = anthropic.Anthropic()

settings = client.organization.plugins.installation_settings.list(
    "plugin_01Hq3vX8kZcN2mB7pR4tY9wL"
)

for setting in settings:
    print(f"{setting.plugin_id}: {setting.installation_preference}")
```